Hermoso Social Scheduler, a plugin for publishing and scheduling a user's own posts, puts an approval step before its actions. Its Claude marketplace listing states: "Each post and change is shown as a preview and runs only after you approve it." The rule covers changes as well as posts, so by the listing's account neither goes ahead until the user has seen the preview and approved it.